**What comes after a passing Linked billing test?**

Your test customer shows as linked, its Claude organization paid for a Claude API request, and the Claude Console confirmed the bill. Customers outside the app's **Test users** list still can't link at this point. The remaining step in Linked billing (beta) is to publish your OAuth app, which opens linking to real customers. Endpoints, parameters and behavior can change during the beta.